The Coursera connector for Claude lets users discover learning content from inside a Claude conversation. Five kinds of content are named in its Claude marketplace listing: courses, short videos, hands-on projects, learning paths and certificates. The listing says this discovery happens instantly, and the material comes from the Coursera catalog of the user's organization.